**Two things to confirm when planning refusal retries**

A team that wants declined Claude Messages API requests, those ending in the `refusal` stop reason, to go to another Claude model has two things to verify. First, does the team's platform and model support the fallback approach it has in mind? Second, if the team writes the retry code itself, can it avoid paying for prompt caching a second time? The feature that can spare that second prompt-cache cost is fallback credit, and the team should check where fallback credit works before counting on the saving.